Updating the escalation contacts or adjusting risk calibration in Product Legal, a Claude marketplace plugin, does not require repeating the full cold-start interview, in which the plugin reads past reviews and learns that calibration. A single item in the product counsel practice profile can be changed on its own through a guided process. The skill offering this is named `customize`.